A developer at a penetration testing consultancy is preparing slides for clients about a new reporting tool. She has notes on safety test results, but a colleague predicts a different question from the audience: what did Anthropic decide about how these models would be deployed? Her draft answer is pieced together from memory and hallway conversation.

The system card for Claude Fable 5 and Claude Mythos 5 is the right reference. It holds two kinds of content: safety evaluations, and the deployment decisions made for the two models. It is available at https://www.anthropic.com/claude-fable-5-mythos-5-system-card.

She replaces her improvised paragraph with a citation to that card and reads its account of deployment decisions before presenting. Her slide also states the access condition plainly: Claude Mythos 5 is available only to organizations verified through Anthropic's verification programs, such as the Cyber Verification Program, and applicants apply to the program covering their use case.